Clarity, problem framing, and completeness are the three areas on which a user can get structured feedback about an invention disclosure, the document that describes an invention. The feedback is produced by a patent-analysis suite belonging to Lightbringer, and a user who has the Lightbringer plugin connected can run that suite on a disclosure directly from a Claude conversation.